A hand-built, cacheable tool result for the Claude PHP SDK's beta tool runner has four keys. Within `foreach ($runner as $message)`, each tool call in `$message->content` gets an entry like this, where `$searchDocuments` is the tool being run:

```php
$toolResults[] = [
    'type' => 'tool_result',
    'tool_use_id' => $block->id,
    'content' => $searchDocuments->run($block->input),
    'cache_control' => ['type' => 'ephemeral'],
];
```

Two messages are then pushed together, Claude's turn first and the results second:

```php
$runner->pushMessages(
    ['role' => 'assistant', 'content' => $message->content],
    ['role' => 'user', 'content' => $toolResults],
);
```

Tool calls are recognized by testing `$block instanceof \Anthropic\Beta\Messages\BetaToolUseBlock`.